**Q: Our shared request builder always sends `thinking: {type: "disabled"}`. That was fine on Opus 4.8, but Fable 5.1 returns 400. Would lowering the effort fix it?**

Lowering effort won't help. On the Claude API, Fable 5, 5.1 and 5.2 and Mythos 5, 5.1 and 5.2 refuse an explicit `thinking: {type: "disabled"}` at every effort level, so there is no setting at which it gets through. Opus 4.8 and Opus 4.7 do accept it, which explains why your builder worked before the model change.

For the Fable and Mythos models, drop the `thinking` parameter from the request altogether. In a builder that serves several models, add the `disabled` value only for models that accept it, such as Opus 4.8 and 4.7.